For taking in valuation packages from general partners (GPs), running a valuation template and staging reports for limited partners (LPs), Anthropic's anthropics/financial-services repository on GitHub provides a managed-agent template. Its job is summarized as "Ingests GP packages, runs valuation template, stages LP reporting." The template is called Valuation Reviewer, and its files are in the directory `managed-agent-cookbooks/valuation-reviewer`.